**Q: I help other developers with the Zoom Meeting SDK, and I keep getting "how do I remove the default buttons?" What's a good way to handle that?**

Start with questions. The Component View UI customization reference in the Zoom plugin for Claude recommends first asking which exact controls the person wants removed, for instance Participants, Audio, Video or Share, and why. The distinction to draw out is UX (user experience) versus compliance.

When the reason is UX, the reference gives two steps. Prefer the supported `customize` options, which Component View (the npm web SDK) accepts through `client.init({ customize: { ... } })`. Where those options don't cover the request, set expectations about what is and isn't controllable. A compliance or policy requirement is treated as not solvable purely via the SDK UI.